**The right access type across SDK languages**

A fleet-maintenance platform has a Go backend and a Java admin tool. A trucking company is about to apply to Anthropic directly, has no record with Anthropic through this platform yet, and the developer needs to know what to create and how the key field is spelled.

For direct applicants to Enterprise Frontier Safeguards (EFS), the platform creates a user profile on Claude Platform, the record Anthropic approves for EFS, with its access type set to `application`. The name varies:

| Where | Name |
| --- | --- |
| API | `access_type` |
| Java, PHP | `accessType` |
| C#, Go | `AccessType` |
| CLI | `--access-type` |

The Go backend sets `AccessType`, and the Java tool sets `accessType`. A customer who already has a user profile doesn't need a new one. If the trucking company serves Claude to customers of its own, the platform uses two user profiles.